Structured outputs, the Claude API feature that holds Claude's reply to a developer-supplied JSON schema, fits content classification. It can sort material such as customer feedback into categories that application code acts on. Given a comment like "Great product, but the delivery was slow.", a request can ask for the category, tags and sentiment, and these arrive as JSON matching the schema.